A key meant to last 3 hours, 1 day, 7 days, or 30 days can be made by picking the matching preset at creation. For a lifetime that none of those four presets covers, the creator enters a custom duration, and for a key without an end date the option is Never. These are the expiration settings for new API keys and Admin API keys in the Claude Console.